**Uploading a plugin through the Customize menu**

The Customize menu in Claude lets a member of a Team or Enterprise organization upload a plugin for personal use. A plugin added this way is installed only for that member and isn't distributed to the organization. If sharing is turned on, the member can still share plugins with specific colleagues or groups. Organization-wide distribution goes through plugin marketplaces, which owners manage in Organization settings > Plugins & skills.